**My agent finished its work and I want to know which files belong to that session. I'm new to the Anthropic Go SDK; what do I call?**

Use `client.Beta.Files.ListAutoPaging`, an iterator that handles paging for you. Two params matter for a Managed Agents session: `ScopeID` holds the session ID, and `Betas` carries the Managed Agents beta constant.

```go
files := client.Beta.Files.ListAutoPaging(ctx, anthropic.BetaFileListParams{
    ScopeID: anthropic.String(session.ID),
    Betas:   []anthropic.AnthropicBeta{anthropic.AnthropicBetaManagedAgents2026_04_01},
})
for files.Next() {
    f := files.Current()
    fmt.Printf("%s %q\n", f.ID, f.Filename)
}
if err := files.Err(); err != nil {
    panic(err)
}
```

`files.Next()` advances the iterator and `files.Current()` returns the file it is on. Once the loop ends, check `files.Err()` to find out whether the listing failed.